**Q: I'm setting up permissions for a Zoom Clips integration. I assume one general Clips scope covers every endpoint, right?**

That assumption doesn't hold. The Clips reference in the partner-built Zoom plugin for Claude says that Zoom Clips API scope names, the permission names an app needs for a call, are defined per operation and are frequently granular. Its advice is to check the Zoom API Hub operation page for the exact scopes before implementation.

In practice, an integration that calls both `GET /clips` and `DELETE /clips/{clipId}` should look up each operation separately on the API Hub. The endpoint tables in the plugin's `clips.md` file give the method, endpoint, summary and operation ID for each operation, and they carry no scope column.